**I expected my browser action handlers to receive loose arguments like `url` and `tab_id`. What signature does Claude's browser toolset actually want?**

Two parameters. In a driver that subclasses `BetaAbstractBrowserToolset20260801` (beta, in the Anthropic Python and TypeScript SDKs), each action handler is called a member method. It receives a `BetaToolsetCallContext` first and a typed input object second. You read fields from that object, such as `input.url` or `input.tab_id`.

```python
def navigate(
    self, context: BetaToolsetCallContext, input: BetaBrowserNavigateInput
) -> BetaBrowserNavigateResult: ...
```

TypeScript members are declared `protected override async`, and they keep names such as `left_click` with the underscore intact. `this.backend` is your own automation wrapper.

```typescript
protected override async left_click(
  ctx: BetaToolsetCallContext,
  input: BetaBrowserLeftClickInput
): Promise<void> {
  await this.backend.click(input.target, input.tab_id);
}
```